After inheriting the billing scripts of a news-summarizing newsletter, a developer wants one command to confirm that the team's admin key can still fetch spending data.

A basic request to the Cost API, part of the legacy Usage and Cost API for Claude Console organizations, makes a good check:

```bash
curl "https://api.anthropic.com/v1/organizations/cost_report?\
starting_at=2025-01-01T00:00:00Z&\
ending_at=2025-01-31T00:00:00Z&\
group_by[]=workspace_id&\
group_by[]=description" \
  -H "anthropic-version: 2026-10-21" \
  -H "x-api-key: $ANTHROPIC_ADMIN_KEY"
```

Here `starting_at` and `ending_at` set the period, and the two `group_by[]` values split costs by workspace and by description. The `x-api-key` header carries a Console Admin API key, since the endpoint is part of the Admin API. Keys scoped to a single workspace don't work. Costs come back in USD as decimal strings in cents. Should the scripts be rebuilt from scratch, the Usage and Cost Analytics API, in beta, is the recommended choice for new integrations.